Forty people answered the ad at Paul's landscaping company. He wants to see what goes out under his name, yet he cannot spend his afternoon saying yes forty separate times.

The hiring-screener skill in Anthropic's Small Business plugin tells Claude to show the owner every candidate message and every calendar invite before it sends, with no exceptions and no batching past the owner's eyes. To keep that manageable, messages are presented grouped with counts, so approving forty is one decision. The skill's example:

```
Ready to send, pending your yes:
  3 interview invites — Marcus R., Dana W., Priya S. (times below)
  2 holds — through Aug 8 — Luis T., Ana G.
  31 declines — Alvarez, Brennan, Cho, Deng, Ferro, … (full list below)
  4 question emails — the "cannot assess" group — Kim, Osei, Vance, Whitlock

Want to read any of them before I send?
```

Holds are updates to strong candidates still under consideration.